An organization owner in Claude for Government who has no seat can fix the problem personally. Owners manage their organization's seats, and that includes giving one to themselves. On opening their own profile in the Account tab while seatless, the owner sees a direct link to the place where the assignment is made, which is Admin → Users.